The first run of a new sync job at a fundraising-CRM company succeeds, yet the `data` array in the response has nothing in it. The job was supposed to fetch Anthropic's newest list of customers who qualify.

That list is the eligibility list for Enterprise Frontier Safeguards (EFS) on Claude Platform. An empty `data` list and a 404 on the request for the newest version lead to the same checks:

- The credential isn't from the platform's internal organization.
- The organization is approved to offer EFS.
- The organization has accepted the EFS terms.

The download needs both the approval and the accepted terms. If the error remains or the list is empty, the developer asks the Anthropic account team. One case needs no fix: when a platform's customers apply to Anthropic directly, it doesn't get the list, and the 404 is expected.